Comparing the P/E ratios of two stocks takes current prices from the web. With the Python SDK and `claude-opus-5-6`, one Messages API request can ask for that while code trims the search results, a feature called dynamic filtering.

```python
client = anthropic.Anthropic()

response = client.messages.create(
    model="claude-opus-5-6",
    max_tokens=4096,
    messages=[{"role": "user", "content": "Search for the current prices of AAPL and GOOGL, then calculate which has a better P/E ratio."}],
    tools=[{"type": "web_search_20260318", "name": "web_search"}],
)
```

No other tool option is required. The name `web_search` and the type `web_search_20260318` make up the whole definition.